# Runbook: slow-tail alert on a Claude API service

**When to use this.** Most tasks finish in the usual time, but a few run far slower than the rest. Those few are the slow tail. The typical wait and the tail respond to different levers, so diagnosis precedes any change.

**Step 1: find the cause.** Pull the timing logs for the slowest tasks and sort them into long work, variance or stalls.

**Step 2: match cause to lever.**

| Cause | Lever | What it costs |
|---|---|---|
| Long work | Limits and signals | A stop that fires costs an answer |
| Variance | Hedged requests, a second attempt sent at a deadline | A second attempt's cost for each task that reaches the deadline |

For stalls, look at three things: retry settings, rate-limit headroom, and compaction, which should run off the user's path.

**Step 3: check what fills the output.** If thinking makes up most of the output, lower effort is a candidate, set per message where turns differ. In a system with subagents running side by side, each subagent can have its own model and effort. Lower effort gives up capability directly in exchange for time, so measure the typical wait and the slow tail, both of them.

**Step 4: verify.** Time the current setup beside the change in the same run, on the same tasks, from the same client. Run the project's eval as well. A difference inside the noise is reported as "can't tell".